"Also include the preferred artist," a tattoo studio's developer adds to the prompt, yet the booking JSON from `claude-sonnet-5-6` never gains an `artist` key. She tries loosening the schema with `additionalProperties: true` and gets a 400 error.

Structured outputs on Claude Platform require `additionalProperties` to be `false` on objects, and any other value is rejected. Claude can therefore return only the keys the schema lists, no matter what the prompt asks for. The new key has to be declared, either in `properties` or as a field of the class or schema passed to the SDK:

```json
{
  "type": "object",
  "properties": {
    "design": { "type": "string" },
    "placement": { "type": "string" },
    "artist": { "type": ["string", "null"] }
  },
  "required": ["design", "placement", "artist"],
  "additionalProperties": false
}
```

JSON outputs and strict tool use share this rule.